**`serverUrl` patterns in `deniedPluginMcpServers` (Claude Desktop on 3P)**

`serverUrl` is the required string in each entry of `deniedPluginMcpServers`, the key (since version 2.16120.0) that blocks remote MCP servers for plugins in Claude Desktop on 3P, the third-party deployment. It holds a URL pattern with `*` wildcards:

```json
{"serverUrl": "https://*.example.com/*"}
```

This example does not match `http://`, `wss://` or `example.com` itself. A pattern that has no scheme matches nothing. Entries in other forms, such as `serverName`, are reported and block all remote plugin servers.